**Q: New to the Plugins API. The endpoint is called "Update Plugin", so is that where I change a plugin's installation settings?**

The name is broader than the job. Update Plugin, `POST /v1/organizations/plugins/{plugin_id}`, changes which stored version of an organization-owned Plugin is served to members, and it does not write installation settings. Those are written at a separate path:

```
/v1/organizations/plugins/{plugin_id}/installation_settings/{target}
```

Avoid calling Update Plugin as an experiment, since it pins the served version and pinning cannot currently be undone through the API or in claude.ai. Both paths belong to the Plugins API, which only Claude Enterprise organizations can use.